**Decision Guide: Conditional Requirements in Sections 9.4.3 to 9.4.6**

Several instructions in the FDA clinical protocol template, part of the clinical-trial-protocol skill in the anthropics/healthcare GitHub repository, apply only under stated conditions. These questions show which ones a given trial triggers.

**Will covariates for a secondary endpoint be specified later?** If the decision is deferred to the statistical analysis plan (SAP), say so in Section 9.4.3. That subsection asks for the statistical procedure (logistic regression and ANCOVA are among its examples), the covariates and factors, and the rationale and selection method for reaching a parsimonious model.

**Is there more than one primary endpoint, or more than one analysis of an endpoint?** Then Section 9.4.3 calls for the statistical adjustment used for Type I error, or reasons why it was considered unnecessary. Endpoints with the same analytic issues can be described as a group.

**Is a safety endpoint formal?** Section 9.4.4 asks how safety endpoints will be analyzed, for example by summary statistics during treatment and/or shift tables. A formal safety endpoint also needs all the factors listed in Section 9.4.2.

**Do baseline statistics apply?** If so, Section 9.4.5 compares intervention groups descriptively on characteristics including demographics and laboratory measurements, and indicates whether inferential statistics will be used. If not, note it as not-applicable.

**Could an interim analysis change the sample size?** Section 9.4.6 then wants a discussion of the statistical algorithm for evaluating results. Criteria for interim review of safety, efficacy and futility are pre-specified to the extent possible.

**Will statistical rules halt enrollment, or are formal interim analyses planned?** For halting rules, describe the techniques and their operating characteristics. For formal analyses, write instructions complete and unambiguous enough for an independent statistician to carry out.